**Q: I'm new to scheduled tasks in Claude Code on the web. Can I run one a single time, or on my own cron schedule?**

You can do either. Claude Code 2.1.334 (December 1, 2026) added One-time and Custom to the frequency menu in the New scheduled task dialog, so a cloud Claude Code task can run once or on a cron schedule. The same release changed what you get when you set up a cloud scheduled task manually on claude.ai/code without a repository. Most new ones became Claude Code tasks that open on claude.ai/code, not Chat tasks. That second change applied to most new tasks of this kind rather than every one.